Where does a file really end up when Claude asks to save it in memory? The application's handler decides, by translating the requested path into whatever storage the developer runs, for instance database keys or a directory for each user. The same handler has to refuse paths that lead outside the memory directory, as a guard against path traversal. The part of the path being translated and enforced is `/memories`, the prefix used by the Claude API memory tool on Claude 4 and later models.